**Q: The site I need builds its content with JavaScript, and there's a form to fill in first. Will Claude's web fetch tool cope?**

It won't. The web fetch tool currently does not support websites dynamically rendered with JavaScript. For pages that need a real browser, whether for JavaScript rendering, clicking, or filling forms, consider the browser use tool on Claude Platform. The division of work is different. Web fetch is a server tool that the Claude API runs for you. Browser use is a client tool: your application drives the browser and returns page text or screenshots to Claude as tool results.